# Questions About What the Early Reachability Audit Counts

These answers describe the Early Reachability Audit in the Claude Security plugin for Claude Code, which maps code that can be reached before authentication, without victim interaction, or before a gating protocol transition.

**Why rank code by where it is reachable instead of by the bugs in it?**
The audit holds that position sets a bug's consequence more than the bug does. One defect is critical in a handler that an unauthenticated attacker drives with a single unsolicited message, and minor in code that only an authenticated peer reaches deep in an established session.

**A feature is disabled unless an operator turns it on. Is it excluded?**
It stays in. The operator chooses the configuration, not the attacker, and deployments in the field run all of them. Every configuration-gated branch is therefore treated as takeable. The options a path needs are kept as metadata and never serve as grounds for pruning.

**A handler requires a login, but anonymous login is accepted. Is it behind authentication?**
No. Anonymous, null or "none" authentication can be satisfied without a secret, so it does not cross the authentication boundary. Code guarded only by such a mechanism is counted as pre-authentication.

**What does 0-click mean here, and where is it informative?**
It refers to the interaction boundary: code that runs when attacker-controlled input arrives, with no action by the victim. Every remote path in a network daemon is 0-click, so the boundary differentiates client and agent software. In those programs, parsers run on message receipt, auto-decoded media, previews and background sync even though the victim has opened nothing.